**"Bundle" keeps coming up in our Claude-in-Slack rollout meetings. What is it, in plain terms?**

A Claude Tag Bundle is a named set of access to your organization's tools, and it's how you give Claude that access in Slack. Claude Tag is the product in which someone mentions Claude in a channel and Claude answers in the thread.

Through the Claude Tag API (beta, limited to Claude Enterprise organizations), you attach a Bundle to a channel or a workspace. You can also change its instructions, GitHub repositories, loaded plugins, service credentials, and allowed or blocked domains. Not every edit is guaranteed to go through: Bundles have their own rules and limits, which decide whether the API accepts or refuses a change.